The platform decides which API can give an agent thinking between tool calls. On Amazon Bedrock and on Amazon Bedrock (bedrock-runtime), the Messages API is the only listed route. A developer who wants the behavior inside Managed Agents finds it listed on Claude Models on Google Cloud (Anthropic managed), on Claude Platform on AWS and on the Claude API, each of which lists the Messages API too. Supported models vary by platform for this feature, which is interleaved thinking.